An IT lead at a manufacturing company knows that a few dozen engineers use Claude through accounts they opened with their work email. He has finished the login and provisioning setup and could pull those accounts into the company organization this afternoon.

He should tell them first. A domain claim in Claude Enterprise cannot be reversed, starts a 30-day migration window as soon as it is initiated, and ends with each personal account deactivated. Custom skills and connected apps don't carry over. The admin's job is to forewarn members who hold personal accounts on the domain before initiating the claim, so that nobody discovers the change only after the old account is gone.

He sends a notice with the planned date, the choice to make, and a contact for questions. Then he initiates the claim on the date he announced.